**Sent back the success message for a `str_replace`, and now the response has no tool call at all. Did something break?**

Check `stop_reason`. If it is `"end_turn"` and the content is text, you are seeing the same ending as Anthropic's text editor tool example on the Messages API. There, `claude-opus-5-6` used the `text_editor_20250728` tool to add a missing colon in `primes.py`. Once the application returned "Successfully replaced text at exactly one location.", the model replied with `stop_reason: "end_turn"` and a single `text` block, with no further `tool_use` block.

That text explained the fix: the error was on line 19 in `get_primes`, and it showed the line before and after. The two earlier responses, which requested `view` and `str_replace`, had `stop_reason: "tool_use"` instead.